`model`, `messages` and `tools` accompany every `client.messages.create()` call in a Python Messages API loop:

```python
response = client.messages.create(
    model="claude-opus-5-6",
    max_tokens=1024,
    messages=messages,
    tools=tools,
)
```

Claude Managed Agents (beta) gives these values new homes. The model and the tools, along with the system prompt, belong to the agent definition. The role of `messages` passes to the session, which stores the history server-side. The client therefore sends events and receives events, and it does not resend earlier turns.